**`cacheWrite` in a `modelPricing` row**

`cacheWrite` is a legacy rate in the `overrides` rows of Claude Code's managed `modelPricing` setting. A row normally needs all five rates: `input`, `output`, `cacheRead`, `cacheWrite5m`, and `cacheWrite1h`. The one exception is that `cacheWrite` fills in whichever of the two cache write rates isn't set. Claude Code versions before v2.1.334 require it. In this row of example rates, `cacheWrite` stands in for both:

```json
{
  "modelPricing": {
    "overrides": {
      "claude-sonnet-4-6": {
        "input": 2.4,
        "output": 12,
        "cacheRead": 0.24,
        "cacheWrite": 3
      }
    }
  }
}
```